# Design note: Kubernetes Secrets in a Claude Enterprise MCP tunnel install

An MCP tunnel stack on Kubernetes uses several Secrets in its namespace, here `mcp-tunnel`. Cleanup jobs and Argo CD configuration should treat them differently.

| Secret | Rule after install |
| --- | --- |
| `tunnel-connect` | Keep it. |
| `tunnel-ca` (your own CA) | Keep it while `values.yaml` names it. |
| `tunnel-tls` (your own server certificate) | Keep it while `values.yaml` names it. |
| `mcp-tunnel` | Keep it with a setup token or your own CA. |
| `tunnel-setup` (setup token) | Delete it once setup passes. |

The `mcp-tunnel` Secret matters because it contains the certificate authority (CA) key that renews the server certificate.

`tunnel-setup` is temporary. It stores the Owner's setup token, which the setup component uses to add a CA through the beta tunnel certificate API. A running install works without the token. Remove the Secret with `kubectl -n mcp-tunnel delete secret tunnel-setup`, and leave `certificates.setupTokenSecret` unchanged, as subsequent upgrades and syncs don't require the Secret.

Deleting that Secret and revoking the token are separate actions, done in that order. After the deletion, an Owner revokes the token under **Setup tokens** on the tunnel's page. This should happen as soon as setup passes, because until revocation or expiry the holder can still add a CA to the tunnel or revoke one.

Argo CD adds two placement rules. The setup token's Secret stays outside the Application's manifests, because Argo CD applies those only after the setup component has run. With your own CA, `tunnel-ca` also stays outside, which protects it from being removed by a prune.